**How to Roll Out a Claude Skill to a Whole Organization**

This guide is for organization Owners on the Claude Team or Enterprise plan who want every employee to follow one approved workflow. A skill is a folder of instructions, scripts, and resources that Claude loads when a task calls for it.

**Step 1: Confirm the prerequisite.** Skills require code execution to be enabled. The feature itself is offered on Free, Pro, Max, Ultra, Team, and Enterprise, while provisioning for all users is an Owner capability on Team and Enterprise.

**Step 2: Write the skill.** Anyone can author one by writing instructions in Markdown, and a simple skill needs no coding. The instructions for a meeting notes skill might read:

```markdown
# Meeting notes format

1. List attendees first.
2. Record each decision in one sentence.
3. End with action items, each with an owner.
```

If the workflow needs more advanced functionality, attach executable scripts to the custom skill.

**Step 3: On Enterprise, consider skill scanning.** Organizations on the Enterprise plan can turn on skill scanning, which checks uploaded skills and plugins for malicious content.

**Step 4: Provision the skill and choose its default.** A provisioned skill shows up automatically in every team member's skills list. As Owner, you set it as enabled or disabled by default.

Employees do not upload or set up the skill individually. Provisioning distributes approved workflows consistently, keeps teams on standardized procedures and best practices, and deploys new capabilities from one central place.